# Questions and answers: when is the MCP Filesystems Working Group finished?

The Model Context Protocol (MCP) Filesystems Working Group aims to give clients one interface for discovering, retrieving and modifying filesystem-shaped Resources. Its charter sets out success criteria.

**Is a published draft enough?**
No. The criterion is acceptance of at least one Extensions Track SEP (specification proposal). The work may be split over several SEPs.

**What do those SEPs have to define?**
They need to define listing scoped to a URI and directory traversal, search evaluated on the server, and the read, write and metadata semantics that are supported. Bulk reads, meaning several URIs read in one request, are named explicitly.

**Does code have to exist?**
Yes, in two forms. Reference implementations are required in at least two Tier 1 SDKs. Separately, two independent server implementations have to exercise the adopted filesystem operations against a common client.

**Would one server tested with two clients count?**
That arrangement does not match the criterion, which asks for two independent servers and a client that is common to both.

**What about proposals that already exist?**
Each one in this space has to be resolved. SEP-2571 (`resources/create` and `resources/delete`) and SEP-2532 (`resources/stream`) were open at the time the charter, last changed 2026-10-27, was written. Both should end up folded in, superseded, or explicitly scoped out.

**Must both be adopted?**
No. Explicitly scoping a proposal out, or superseding it, counts as resolving it.